Workshop attendees at a science-journalism conference need one block of text that they can paste into a terminal to get a fact-finding agent. The organizer wants it to read like a settings file, with no flags and no extra downloads.

With the `ant` CLI, the whole request body can be a YAML heredoc, which is text passed inline on standard input:

```bash
ant beta:agents create <<'YAML'
name: Research Agent
model: claude-opus-5-6
system: |
  You are a research assistant. Cite sources for every claim.
tools:
  - type: agent_toolset_20260401
YAML
```

The `system: |` block holds a multiline system prompt, `tools:` is a list, and the final `YAML` line closes the document. Quoting the delimiter disables variable expansion in the body. Agents are in beta, and the `beta:` namespace sends the right `anthropic-beta` header without any extra flag.